Restaurant managers often don't see a produce order until the next morning, so the developer of a kitchen-supply agent added a timer that denies unanswered approvals after ten minutes to avoid paying for a night of waiting.

The timer may not save anything. In Claude Managed Agents sessions with async tools, created with `async_tools={"type": "enabled"}`, a call that waits on you accrues no runtime once nothing else runs and the session is idle. An order left for the manager overnight costs no runtime under those conditions.

What does count is the `running` status. Runtime accrues whenever the session is `running`, including while the agent is only waiting for one of its scripts or for a call that the server runs. If a price-comparison script is still working beside the pending approval, that time accrues runtime. The session's status, not the agent's visible activity, is the thing to watch.